The plan that Claude drafted for a neighborhood pantry's inventory tracking looked excellent to Ruth, the part-time director, until she pictured her retired volunteers trying to run it. There is no software budget, and nobody on staff is technical.

Ruth does not need to start over. In the same Claude.ai conversation, she can ask Claude to refine the proposed workflow solution for her real constraints. She might write: "The solution you suggested sounds great, but I need to adjust for our reality. We can only use free tools, we don't have technical expertise on staff, and I need this to work for someone with limited AI experience. Can you simplify this and make it more accessible?"

The request can name whichever limits apply, whether that is free tools only, limited tech expertise, or team members who are new to AI.